**Claude Tag admins and channel managers**

A Claude Tag admin, a member whose custom role includes the Enterprise plan's **Claude Tag Admin** permission, can add and remove channel managers under one further condition. The admin's role must also set **Identity & Access** to **Can manage**. Channel managers are members of the Claude organization named to set up specific Slack channels for Claude Tag.